**Q: New to this. Can Claude help me draft my own guidelines for what I share with AI tools?**

Yes, and Claude Academy's beta course AI Fluency for Scientists includes an exercise for it. In a claude.ai chat, tell Claude your role and research area, and ask it to list the material you probably handle. For each item, have it suggest share, change first, ask first or don't share, based on whose it is, whether it could identify a person, and whether your agreement with the tool covers it. End with:

```
Let me correct the list. Then give it to me as a file called “sharing rules” that I can download.
```

Correct the list before downloading. Claude doesn't know your institution's policy, so mark anything you aren't sure of as "ask first".